**Two valid ways to write the same tool override**

Both of these objects, placed in the `configs` array of `agent_toolset_20260401`, disable the built-in `bash` tool of a Claude Managed Agents (beta) agent:

```json
{ "name": "bash", "enabled": false }
```

```json
{ "type": "bash", "name": "bash", "enabled": false }
```

A request is valid in either form when its entries use nothing beyond `name`, `enabled` and `permission_policy`. The extra field in the second form is `type`, which the server can infer from `name` and always includes in responses. C# and Go capitalize the fields as `Type` and `Name`.